**Passing a file as a stream or a path from Java**

A file can be handed to Anthropic's Java client either as a byte stream or as a file system location. File params began accepting the two corresponding Java types, `InputStream` and `Path`, on March 6, 2025. The change shipped in version 0.7.0 of the Anthropic Java SDK (anthropic-sdk-java), one day after 0.6.0 refactored the multipart form-data implementation.